**Questions admins ask about models in Cowork and unified conversations**

`availableModels` is Claude Code's model allowlist, here delivered through server-managed settings from the claude.ai admin console. Cowork is the agentic-work tab in the Claude Desktop app.

*Does our list limit Cowork?*
On a Team plan it does, as long as the list isn't empty. On an Enterprise plan it no longer does: as of November 30, 2026, claude.ai stopped applying it to Cowork sessions and to conversations in the new unified Claude experience. Claude Code used outside Cowork remains bound by it.

*What does an Enterprise admin use in its place?*
Disable the model under **Organization settings > Models** (claude.ai/admin-settings/models). This creates an organization model restriction.

*Can we turn off Haiku there, or turn off a model just for Cowork?*
Neither is possible. The Models page offers no switch for Haiku models, nor for any model that isn't generally available, and it can't disable a model for one product alone.

*Why can a member still use a model that we disabled?*
Look for a setting for the **Auto** option. If you see it and have turned it on, members who get Auto keep access in Chat and Cowork to disabled models that Auto covers.

*We are on a Team plan, and a unified conversation ran on an unlisted model. Why?*
The list is first checked when the conversation runs in a remote Cowork session, for instance to work with files or run code. At that point a conversation on an unlisted model normally changes to a listed one, with no notice shown. Picking an unlisted model in that remote session fails, and the message normally starts with `Your organization's settings don't allow this model here`.